Two numbers reported by Claude Code's retention cleanup sweep should be read as minimums. The total of deleted items, which spans the covered data directories and includes session files, can run low because an entire directory tree may count as a single item and a few cleanup passes aren't counted; it appears as `artifacts_deleted`. The count of files kept for being inside the retention period comes only from per-file sweeps, and a value above zero is ordinary steady-state behavior; it appears as `files_retained_fresh`. Both belong to the `claude_code.retention_sweep` OpenTelemetry event (v2.1.227 or later).